Marco looks after the deployment scripts at a logistics firm. He is comfortable with Claude Code reading files through its connected tools, but he wants a sign-off before any consequential action goes ahead, and he wants a record to look back on and a view of token spending.

The Sosa Governor plugin for Claude Code covers these needs, according to its marketplace listing. It does four things. It classifies MCP tool calls by impact level. It enforces approval gates for high-impact actions, so those actions require approval. It tracks token budgets. It also maintains audit logs.

For Marco, the classification separates calls by how much they affect, the approval gates cover the high-impact ones, the budget tracking addresses his spending question, and the audit logs supply the record. He adds the plugin from its Claude marketplace page.